**Where do the plugins on Claude's plugins page come from, and is the directory paid-only?**

*I see directory plugins on my personal Free account but not on my work Team account, which seems backwards.*

The directory isn't limited to paid plans. Its plugins appear on Free, Pro, Max, Ultra, Team, and Enterprise. The listing at claude.ai/customize/plugins draws on three places: Anthropic's default marketplaces, the directory, and any plugins your organization provides.

Team and Enterprise plans add a condition. There, an Owner chooses which Anthropic sources the organization includes, and members see the directory only if the organization keeps it. That Owner choice would explain why the directory is absent from your work account.